**Questions and answers: dreaming and memory in Claude Managed Agents**

*What does "dreaming" do in Claude Managed Agents?*
Dreaming works on an agent's memory. The description of a Code with Claude session on the topic says that it "verifies and enriches memory between sessions." Verifying and enriching are the two functions named there.

*When does dreaming take place?*
By the same description, it takes place between sessions.

*How do memory and dreaming relate to self-learning?*
The Code with Claude session presents them as a pair. Memory and dreaming together are what it credits with turning Claude Managed Agents into self-learning systems, and explaining how they do so is its stated subject.

*Which session covers this?*
Its title is "Memory and dreaming for self-learning agents", and it is listed among the Code with Claude sessions on claude.com.

*Does the session deal only with dreaming?*
No. Alongside its account of how dreaming checks and adds to memory, it walks through design considerations for memory architectures.

*Can it be watched?*
Yes. The session's page on claude.com links to a recording.